An owner about to join a call can say "quick snapshot before a call" and get the TL;DR and #1 Priority alone. Asking "anything urgent" or "watch list" brings every risk and the Watch List but skips the metric sections. A "deals check" or "pipeline only" request covers Pipeline and stalled-deal risks, and "financial check" or "just cash" covers Cash & Finance with receivables-related risks. These scope variants are defined by the business-pulse skill in Anthropic's small-business plugin (anthropics/knowledge-work-plugins).